A warehouse scheduling tool calls Claude from several background jobs in one Google Cloud project. To see what had been called, the developer wrapped each call in a function that appends a line to a text file, and new jobs keep forgetting to use the wrapper.

With Claude Models on Google Cloud (Anthropic managed), the Claude API that Anthropic runs and you reach through Google Cloud, Cloud Audit Logs records API activity in the project itself. The entries are filed under the service name `claude.googleapis.com`, so that is the name to look for.

Two limits apply. Only requests that travel through `claude.googleapis.com` produce entries. And most routes, messages among them, fall under Data Access logs, which are off until someone enables them for that service in the project's audit log settings.